**Q: While testing my MCP App, I clicked my send button and a warning showed up over Claude's message box. Did I break something? And what happens if a user is halfway through typing?**

The warning isn't a sign of a bug. When Claude fills the user's message box with text that your app's UI sent through `app.sendMessage`, a caution can appear above the box. It opens with "Use caution before running this prompt." Since the user may see your text under that caution, write it as a request they can read and agree to.

Half-typed text is protected. If the user already has a draft in the message box, Claude doesn't replace it with your app's text unless the user agrees.